**Bug triage: a PHP search agent that loses Claude's turn**

**Reported.** An agent built on the PHP SDK's tool runner (beta) with `Model::CLAUDE_OPUS_5_6` was changed so that its document search results could be cached. Since then, the history has been missing the assistant message that requested the search. The new line was:

```php
$runner->pushMessages(['role' => 'user', 'content' => $toolResults]);
```

**Goal of the change.** The goal is sound. Tools that return a lot of data, such as document search, gain the most from `cache_control`, because prompt caching lets subsequent API calls reuse the result. Hand-building the block was also necessary: the PHP runner provides no callback for altering the `tool_result` block it generates.

**Cause.** Normally the runner appends each turn's messages itself. Calling `pushMessages()` marks the state as mutated and switches that automatic append off for the current turn. The caller then owes both messages, and this call supplied only one.

**Fix.** Push the assistant message first, then the user message holding the results. Here `$searchDocuments` is the tool that was passed in `tools:`.

```php
foreach ($runner as $message) {
    $toolResults = [];
    foreach ($message->content as $block) {
        if ($block instanceof \Anthropic\Beta\Messages\BetaToolUseBlock) {
            $toolResults[] = [
                'type' => 'tool_result',
                'tool_use_id' => $block->id,
                'content' => $searchDocuments->run($block->input),
                'cache_control' => ['type' => 'ephemeral'],
            ];
        }
    }

    if ($toolResults !== []) {
        $runner->pushMessages(
            ['role' => 'assistant', 'content' => $message->content],
            ['role' => 'user', 'content' => $toolResults],
        );
    }
}
```

**Keep the guard.** A `BetaToolUseBlock` in `$message->content` is how the loop recognizes a tool call. On a turn with none, `$toolResults` stays empty, `pushMessages()` must not be called, and the untouched state lets the loop exit.

**Scope.** The skip covers only the turn in which `pushMessages()` is called, so every turn whose results need the cache marker repeats the two-message push.